Logging out of the Claude for M365 add-in deletes a user's saved Outlook conversations and writing style, yet some collector fixes require it. Already connected users of Claude in Excel, PowerPoint, Word, or Outlook do not receive certain corrected OpenTelemetry collector addresses until they log out and then sign back in. This applies when the `otlp_endpoint` value is set in the add-in's manifest URL or in an Entra ID claim.